**Why a "forbidden" response ends the call**

Rafael runs a wholesale ordering connector for Claude. Signed-in buyers can read their orders, but changing one takes extra permission. His MCP server replies with a bare `403` when the permission is missing, and buyers hit a dead end with no offer to grant more access.

Claude re-authenticates on a `403` in one case only: the response carries `WWW-Authenticate: Bearer error="insufficient_scope"`. That is scope step-up, in which a signed-in user whose token lacks a needed scope is asked to authorize again. Any other `403` is surfaced by Claude as a terminal error.

Rafael should add the challenge header and name the scopes:

```http
HTTP/1.1 403 Forbidden
WWW-Authenticate: Bearer error="insufficient_scope", scope="orders:write"
```

The `scope` value should list every scope the buyer still needs alongside the new one. Claude then prompts for re-authorization and, on consent, retries the same tool call.